**Review comments: updating a member's monthly limit from a budget sheet**

A pull request syncs per-member caps into a Claude Enterprise organization through the Spend Limits API, using the Python SDK and an Enterprise Admin API key with `write:spend_limits`.

```python
def update_cap(client, user_id, old_limit_id, dollars):
    client.beta.organization.spend_limits.delete(old_limit_id)
    client.beta.organization.spend_limits.set(
        scope={"type": "user", "user_id": user_id}, amount=dollars
    )
```

**Comment 1: the delete is unnecessary.** `POST /v1/organizations/spend_limits` is an upsert keyed on `(scope, period)`. If the user already has a limit for that period, `set` overwrites it in place.

**Comment 2: the delete has side effects.** `DELETE /v1/organizations/spend_limits/{spend_limit_id}` removes the per-user override and returns the member to any inherited seat-tier, group or organization default. Should `set` fail afterward, the member stays on that default. The endpoint also cannot remove seat-tier, group or organization-level rows, so `old_limit_id` is unusable whenever it refers to one of them. Reserve `delete` for members who should lose their override.

**Comment 3: wrong unit.** `amount` is a string in minor currency units. In USD, $750.00 is written `"75000"`.

**Comment 4: the response is discarded.** `set` returns a `spend_limit` object holding `id`, `created_at`, `updated_at`, `scope`, `amount`, `currency` and `period`. For the call below, expect values such as `"USD"` and `"monthly"`. Store the `id` for a later removal.

Suggested version:

```python
def update_cap(client, user_id, cents):
    limit = client.beta.organization.spend_limits.set(
        scope={"type": "user", "user_id": user_id}, amount=cents
    )
    print(f"id: {limit.id}, amount: {limit.amount}")
    return limit.id

update_cap(client, "user_01AbCdEfGh", "75000")
```